Training data cutoff and reliable knowledge cutoff are listed separately for Claude Opus 5, and both are May 2026. The reliable knowledge cutoff is defined as the date through which a model's knowledge is most extensive and reliable. For `claude-opus-5`, a legacy model released on July 24, 2026, the two cutoffs fall in the same month.